**Will it come back tomorrow?**

On the 24th, an auction house's lot-description generator stopped getting responses from Claude. Nobody had configured a budget, and the developer hoped that waiting overnight would fix it.

The tool runs on Claude Models on Google Cloud (Anthropic managed), the Anthropic-run Claude API reached through a Google Cloud project. Its Start, Build, and Scale usage tiers each carry a monthly spend cap, and at the cap API usage pauses until the next month. The cap is visible in the Claude Console at `platform.claude.com/spending/spend-limits`.

To restore access sooner or raise the cap, request higher limits with the form on the **Rate limits** page. Organizations with HIPAA readiness, zero data retention, or customer-managed encryption keys go through their account representative or sales instead.

The bill can exceed the cap. Recent usage can take a few hours to count, requests can keep succeeding meanwhile, and that usage is charged.